**My understanding is that the Zoom plugin's Contact Center web example throws away an engagement's saved state on any status change. Correct?**

That is mistaken: deletion needs two conditions. The `onEngagementStatusChange` listener removes the current engagement's entry from `stateByEngagement`, the `Map` that holds state per engagement ID, only when `engagementStatus.state` equals `"end"` and `currentEngagementId` is set.

```javascript
zoomSdk.addEventListener("onEngagementStatusChange", (evt) => {
  const state = evt?.engagementStatus?.state;
  if (state === "end" && currentEngagementId) {
    stateByEngagement.delete(currentEngagementId);
  }
  render(currentEngagementId, state);
});
```

What does happen on every status change is the re-render. The `render(currentEngagementId, state)` call sits outside the `if` block, so it runs with the new state whether or not an entry was deleted.